Raising the token limit on a single request is enough only when that request is the one asking Claude Opus 5.6 for a summary, which is on-demand compaction; even then, code should be ready for a summary that is missing. When summaries are triggered by a token threshold, all requests that enable the feature need the higher `max_tokens`, or the summary may be truncated or absent without any error being raised. Both modes belong to the compaction beta and share the same minimums: 16,000, or 64,000 plus streaming at `xhigh` or `max` effort.